A freelance web developer tried having Claude script its tool calls, then found that he missed Claude in Chrome, which is unavailable in that setup. He remembers enabling the option in more than one place and wants it reliably off.

The option is Code Mode, Claude Code's experimental feature controlled by `CLAUDE_CODE_EXPERIMENTAL_CODE_MODE`. One way to turn it off is to remove the variable from his shell, from `~/.claude/settings.json` and from any `--settings` file, then start a new session. The other way keeps the variable and changes its value to `0` in any of those places, for example in `~/.claude/settings.json`:

```json
{
  "env": {
    "CLAUDE_CODE_EXPERIMENTAL_CODE_MODE": "0"
  }
}
```

A `0` in one place wins: Code Mode stays off even if a `1` is still set somewhere else.